**Q: We've shipped a few SDK integrations, but this one has me stuck. With the Zoom Contact Center Android SDK, our listener never receives any events. When should it be registered?**

Register it before you call `fetchUI`. That is the fix given under "Events Not Firing" in the Contact Center Android troubleshooting guide, part of the partner-built Zoom plugin for Claude in the anthropics/knowledge-work-plugins repository.

The guide puts the problem down to listener timing, which can go wrong in two ways: the listener is attached after the service has launched, or it is removed early. Check the order of your calls so that listeners are added ahead of `fetchUI`, and also look for code that removes a listener too soon.